**Q: Am I right that the Middesk plugin for Claude comes as a connector plus a couple of extra pieces, and that the connector points at a server Middesk runs?**

Yes, that matches the plugin's listing in the Claude plugin marketplace. Three items are included. One is the connector, named Middesk, which connects to `mcp.middesk.com`, the address of Middesk's hosted MCP (Model Context Protocol) server. The other two are components named `lookup` and `verify`. With `lookup`, the plugin finds businesses in the user's Middesk account and reports on them, while `verify` carries a Middesk verification through from start to finish.